# Questions and answers on time, memory and disk in Claude Code 2.1.309 and 2.1.310

These answers cover resource-related improvements to Claude Code, Anthropic's agentic coding tool.

**How much shorter did the pause after an edit become in VS Code?**
In the chat panel, Claude Code waits for new problems after each Edit or Write. Version 2.1.309 cut that wait to 0.75 seconds in most cases. It had been 1 to 1.5 seconds.

**Which platform got faster git?**
Windows. Many of the git commands that Claude Code runs for itself were sped up there in 2.1.309. A companion change applied to all platforms: errors from those commands show in English even when git is set to another language.

**What improved for very large transcripts?**
Release 2.1.310 improved the memory use of non-interactive sessions, which are those run with `-p` or the Agent SDK, during compaction when the transcript file is very large.

**What happens when the disk fills?**
As of 2.1.309, a Bash command that a full disk cuts off reports the cause and names the folder where space must be freed. Starting on a full temp volume prints a clear message in place of a raw ENOSPC error.

**Is there any warning that a choice will lead to permission prompts?**
In one case, yes. Auto mode prompts before the first read outside the working directories, and since 2.1.310 that prompt says when blocking such reads makes shell commands ask for permission.